**Decision guide: does self-hosting change data handling for Claude Managed Agents?**

Self-hosted sandboxes let a worker process on your own hosts run the tool calls for Claude Managed Agents sessions. The feature is in beta. Running the worker yourself changes where tool calls execute, so it is worth checking separately what it does to data handling eligibility.

*Is zero data retention (ZDR) available?* As a rule, no. Claude Managed Agents is not ZDR eligible. One exception exists: self-hosted Managed Agents under Legacy ZDR. Both halves of that condition matter. Self-hosting outside Legacy ZDR does not qualify, and the exception names only the self-hosted form of Managed Agents.

*How long do transcripts stay?* A session is a stateful resource. Its transcript remains until you delete it, so removal is an action you have to take.

*Is HIPAA eligibility available?* No. The lack of HIPAA eligibility extends to all Managed Agents sub-features, and self-hosted workers are among them. Unlike the ZDR rule, this one has no exception for self-hosting.

*Which endpoints does this status cover?* Three:

- `/v1/agents`
- `/v1/sessions`
- `/v1/environments`

| Deployment | ZDR | HIPAA |
| --- | --- | --- |
| Self-hosted Managed Agents under Legacy ZDR | Covered by the exception | Not eligible |
| Any other Managed Agents use | Not eligible | Not eligible |

To use the table, first establish whether the deployment is self-hosted and under Legacy ZDR. That answer settles the ZDR column. The HIPAA column reads the same in either row.